Alert deadlines are part of the program requirements for Enterprise Frontier Safeguards (EFS), a beta that you set up in the Claude Console on Claude Platform. Before your company accepts the terms, the Verification Portal (portal.anthropic.com) can ask it to confirm that it will meet two time limits for Anthropic's alerts. The first is to respond within 48 hours. The second is to report back within 7 days.